`invalid_scope` from the pushed authorization request (PAR) endpoint or the token endpoint tells an app that a requested scope isn't allowed for it. In signing in with Claude (beta), a standard authorization request with the same problem behaves differently: an error page appears and no redirect follows. The remedy is identical for both forms. Turn the scope on from the app's **Permissions** tab, or remove it from the request.